Claude Opus was the model with which experts at Bristol Myers Squibb (BMS) were treating Claude as a PhD-level advisor and thought partner, according to Anthropic's customer case study on the pharmaceutical company. The same case study said that each model generation widened the scope of work BMS entrusted to Claude, and that several new use cases were under evaluation.